The Verification Portal (https://portal.anthropic.com) is a link that the Claude Console might display when a platform adds or marks an end customer's user profile. A platform that marked the customer as eligible for Enterprise Frontier Safeguards (EFS) doesn't need that link. Anthropic accepts the platform's mark in place of its own verification, so on Claude Platform the platform neither creates nor sends an EFS verification link for that customer.